**Where user details appear in an increase request response**

A user's name, email address and ID, such as `"user_01WxYzAbCdEfGhJkMnPqRsTu"`, show up in objects marked `"type": "user_actor"` when the Claude API's example returns a spend limit increase request. Such an object holds `name`, `email_address` and `user_id`, along with a true-or-false flag called `deleted`. At the top level of the example Get Spend Limit Increase Request response, two fields use this shape: `actor` and `resolved_by`.